**A second request, and no error anywhere**

Site reliability engineer Oskar notices a session being asked for a runner again with no recorded failure. In his Claude Code self-hosted environment (public beta on Team and Enterprise plans), the orchestrator's `spawn-runner` hook received `CLAUDE_RUNNER_SPAWN_REASON=no_runner_registered` (orchestrator v2.1.318 or later).

That value means no runner registered for the previous request within `--expected-spawn-seconds`, and Anthropic recorded no failure report for it. The session's earlier orchestrator log lines decide where Oskar looks:

- `stop: no nack for session=` or `nack failed session=`: no failure report was recorded. He reads any hook error before the line and checks whether the orchestrator was stopping.
- `ok session=`: the hook exited 0, so he checks that its runner started and registered within `--expected-spawn-seconds`.
- Nothing on any replica: he checks the orchestrators for restarts and `poll failed` lines.